**Reference: The Tools and Functions of the Fyxer Plugin**

*What is Fyxer?* It is a Claude marketplace plugin for working with email and meetings, with a listing that reads "Search your inbox, and draft replies in your voice."

*How many tools does it expose, and what are they called?* Fyxer provides eight. Grouped by the verb that begins each name, they are:

- Names starting with "search": search_context, search_meetings
- Names starting with "find": find_recordings
- Names starting with "get": get_recording, get_meeting, get_transcript
- Names starting with "draft": draft_email
- Names starting with "resolve": resolve_person

*What can a user ask it?* Questions can cover the inbox and meeting notes at once. Fyxer's listing gives action items, decisions and key discussions as the things these questions can surface, and it adds that meeting summaries and transcripts can be pulled up.

*How does drafting work for the user?* The user explains what the message should say. The result, as the listing puts it, is a reply in the user's voice that is ready to send.

*How is it added?* Fyxer's page in the marketplace offers an "Add to Claude" link that opens in a new tab.